Beta headers ceased to be required for five Claude API features on December 17, 2024:

- the Models API
- the Message Batches API
- the Token counting API
- prompt caching
- PDF support

The last of these processed PDFs to analyze the text of a document together with its visual content. From that date, all five were available in the Claude API with no beta header on the request.